**Paging through tunnel certificates in the Claude API**

*I figured `page=2` would get me the second page of a tunnel's certificates. Isn't `page` a page number?*

No, `page` takes a cursor. The List Tunnel Certificates endpoint, `GET /v1/tunnels/{tunnel_id}/certificates`, returns a `next_page` field holding the pagination cursor for the following page. The optional `page` query parameter is a string that accepts an opaque cursor from a previous `list_tunnel_certificates` response, so you pass the value along rather than building it yourself.

Make the first request without `page`, then send each response's `next_page` as `page` on the next request. Stop when `next_page` is null, which means there are no more results. Include `anthropic-beta: mcp-tunnels-2026-06-22` each time, since the Tunnels API is a research preview that may change without a deprecation period.